# How Claude Code records the system prompt for a conversation

Claude Code has four command-line flags that set the text of the system prompt. `--system-prompt` and `--system-prompt-file` replace the default prompt, while `--append-system-prompt` and `--append-system-prompt-file` add to it. By default, the text from these flags is applied at one moment: the conversation's first request. Claude Code builds the system prompt then, once, and records the result in the session.

The recorded prompt belongs to the conversation rather than to the launch. Every later request reuses it until the conversation is compacted. This stays true after you quit and come back with `--continue` (`-c`), which reopens the most recent conversation in the current directory, or with `--resume` (`-r`), which reopens a session by ID or name.

Consider three launches in the same directory, with no compaction in between:

```bash
claude --append-system-prompt "Always use TypeScript"
claude -c --append-system-prompt "Always reply in French"
claude -c
```

The first launch starts a conversation, and its first request records the default prompt plus `Always use TypeScript`. The second launch passes different text, but requests keep using the recorded TypeScript prompt. The French instruction would take effect only once the conversation is compacted or in a new conversation. The third launch passes no system prompt flag at all, and that absence is deferred in the same way. The TypeScript instruction stays in force until compaction or a new conversation.

This is the default, and it has exceptions. Passing `--system-prompt-snapshot off` rebuilds the prompt on every request, and bare mode outside cloud sessions leaves recording off unless `--system-prompt-snapshot on` is passed. Versions before v2.1.268 also behaved differently in some sessions.